**Is Context Editing on the Claude API a plain on/off switch? I'm writing a design note and want to list what we'd have to decide.**

It has more controls than a switch. Context Editing clears content from Claude's context, and you configure it with thresholds that govern what gets cleared. It also includes a minimum-to-clear setting, so your note should record a value for that alongside the thresholds.

Add a third line for caching. Using Context Editing has an effect on the prompt cache, so a team that relies on prompt caching should review the two features together. The decisions to list are the thresholds, the minimum-to-clear setting, and how you will account for the cache effect.